After a product line was cancelled, Ingrid, an IT engineer at a manufacturer on a Claude Enterprise plan, has to tidy up the web pages that its developers published from Claude Code. She wants an inventory, a saved copy of the useful ones, and the rest removed. Asking former team members to send her links one by one is slow.

Those pages are artifacts, interactive pages published from Claude Code sessions to claude.ai. On Enterprise plans, the Compliance API has artifact endpoints covering all three jobs: they list the organization's artifacts, download a version's content, and delete an artifact. Ingrid lists the artifacts first, downloads the content of the versions worth keeping, and then deletes the ones nobody needs. To learn who published, shared, or deleted an artifact, she queries the Compliance API's Activity Feed, also on Enterprise plans.